Security analysis that took 5 hours was compressed to 7 minutes, with 95% accuracy and a 99.3% threat suppression rate, in an example Anthropic gave of agents supplying expertise that is hard to hire. According to the November 2025 article "Building AI agents for startups," Claude was used to reproduce how elite security operations center (SOC) analysts investigate. The company was eSentire, whose managed detection and response service protects critical infrastructure in 80+ countries.